**What's the difference between leaving out `keep` and leaving out the thinking-clearing edit altogether?**

They give different results. With Claude API context editing (beta header `context-management-2025-06-27`), sending `{"type": "clear_thinking_20251015"}` with no `keep` applies `{type: "thinking_turns", value: 1}`, and that holds on every model. Omitting the strategy entirely leaves you with the model's own default instead. Take Claude Sonnet 4.6, whose default is to keep all prior thinking. Without the edit, it keeps everything. With a bare `clear_thinking_20251015` edit, it drops to one turn, even though its per-model default is more generous. If you include the strategy and want all earlier thinking retained, write `"keep": "all"` explicitly.